The response from a Claude API request with citations enabled might contain multiple text blocks. Citations are references to the document passages that support what Claude says. Each text block can hold one of Claude's claims together with a list of citations backing it. To identify which document it draws on, a citation carries a document index, which is 0-indexed according to the list of all documents in your original request. The first document you sent has index 0.